Encrypting an Anthropic Workspace's stored data with a customer-managed encryption key (CMEK) has two prerequisites: the organization must have CMEK enabled, and a key configuration must exist, created through the External Keys API. The Workspace then refers to that configuration by its ID. In the Anthropic Terraform provider, the `anthropic_beta_workspace` data source reports this ID in the attribute `external_key_id`.